Streaming clients usually assemble content from deltas, but the advice produced by the Claude API's beta advisor tool needs no assembly. When the advisor model finishes its call, a single `content_block_start` event delivers the whole `advisor_tool_result`, after which the executor model (the one performing the task) resumes its streamed output. Code that wants the advisor's token counts should read the `message_delta` event that follows, where the `usage.iterations` array has been updated to include them.